If your team keeps its work in Asana, GitHub or Linear and a Claude Managed Agents agent has to use that service, connect the service's MCP server. MCP stands for Model Context Protocol, and such a server offers third-party capabilities in a standardized form. The agent needs two settings. When you create it, list the server in `mcp_servers`, then add an entry of type `mcp_toolset` to `tools`, which grants access per server. The credentials come separately, from a vault attached at session creation.